A freelance developer has written his own rules that bump search results up or down before they reach Claude, and the rules keep breaking. The Claude Cookbook guide "Enhancing RAG with contextual retrieval" (September 13, 2024) offers a three-step reranking pipeline in Python, in which a dedicated model rescores the retrieved chunks.

1. Over-retrieve: fetch 10x more results than needed, for example 100 chunks when 10 are needed.
2. Rerank: score all candidates with Cohere's `rerank-english-v3.0` model.
3. Select top-k: return only the k highest-scoring results.

```python
semantic_results = db.search(query, k=k * 10)
rerank_response = co.rerank(
    model="rerank-english-v3.0", query=query, documents=documents, top_n=k
)
```

In this code, `db` is the guide's `ContextualVectorDB` vector store, `co` is a Cohere client, and `documents` is the list of candidate texts built from `semantic_results`. Setting `top_n=k` limits the response to the final k chunks.